**Annual seat fees plus separate usage charges on legacy Claude Enterprise seats**

Seat fees once a year, usage charged on top at API rates, and, for sales-assisted plans, usage invoiced in arrears after it is consumed: usage billing under this pattern works the same way as on the current single Enterprise seat in Claude Enterprise. It is how billing runs for organizations that still hold the legacy Chat and Chat + Claude Code seats, which only organizations provisioned before the transition to the single seat have.